Cluster pod ranges, Service ranges, node addresses and API server addresses should all be unreachable from the Kubernetes pod that runs Claude Code's self-hosted Agent Proxy. The cloud metadata address belongs in the same group, unless the pod's identity uses that address. Because the example NetworkPolicy allows egress to `0.0.0.0/0` and `::/0`, each of these ranges has to be carved out of the matching `ipBlock`, once for IPv4 and once for IPv6. The field that holds them is `except`.